When a pull request shows changed files that have nothing to do with its subject, a stale base can be the cause, so a contributor should rebase onto the current base before requesting review. The branch to target is the default one. Its name is `main` in the public repository, but elsewhere it should be looked up rather than guessed:

```
gh repo view --json defaultBranchRef
```

Both instructions come from the shared branch rules in `CLAUDE.md`, the contributor guide of the anthropics/anthropic-sdk-rust repository on GitHub.